`display` is an optional field in the Python Agent SDK's `ThinkingConfig`, the type that controls extended thinking. Its type is `ThinkingDisplay`, and it determines whether thinking text is returned `"summarized"` or `"omitted"`. The `adaptive` and `enabled` variants both accept it. The `disabled` variant does not, since `type` is its only field.

```python
ThinkingDisplay = Literal["summarized", "omitted"]


class ThinkingConfigAdaptive(TypedDict):
    type: Literal["adaptive"]
    display: NotRequired[ThinkingDisplay]
```